**Why the folder picker no longer starts in Documents**

A high school teacher creates a Cowork project in Claude Desktop for next term's lesson plans. Later he looks in his Documents folder, where his spring projects live, and finds nothing new there. He worries that the work is gone.

The likely cause is a changed default. Claude Desktop v1.11187.4 (2026-06-05) updated Cowork's New project folder picker, the dialog for choosing a new project's folder. It began defaulting to the Claude data folder instead of Documents:

```
New default: ~/Claude/Projects
Old default: ~/Documents
```

If he accepted the suggested location, `~/Claude/Projects` is the place to look, where `~` stands for his home folder. The change concerned where the picker defaults for new projects, so he should check the folder shown there when creating the next one.